**When a requested connector disappears from the list**

If the only person who asked for a directory connector in claude.ai leaves a Claude Enterprise organization, the entry for that connector drops out of API results. Where other current members asked for the same connector, the entry stays, but the departed member's ask no longer counts toward it. Membership decides this: a Connector Request, the grouped record of those asks, needs at least one current requester to be returned by List Connector Requests (`GET /v1/organizations/connector_requests`) in the Claude API's beta Connectors API.